**Near the end of Create session there's a checkbox about being authorized to use a vault. When do I select it, and is my new agent saved yet?**

Start by cleaning up the **Credential vaults** list in the Claude Console's **Create session** dialog box. Vaults hold credentials, such as one for an MCP server that you reach through an MCP tunnel (research preview). Remove each vault that this Claude Managed Agents session doesn't need. If any vault is left afterward, select the checkbox to confirm that you are authorized to use it.

The agent is saved in the final step. When you click **Create session** in the dialog box, the Console saves the new agent and opens the session.